**Why a pilot of your own key belongs in a separate Claude Enterprise organization**

Every user in a Claude Enterprise organization feels the effect when an encryption key is added, because some features are turned off or changed for all of them. The key applies organization-wide and can't be removed afterward. An evaluation should therefore happen in a different organization from the one people rely on. This holds for customer-managed encryption keys (CMEK), including keys kept in Azure Key Vault.